Anthropic's published savings give only a direction and a rough size for each Claude API cost lever, so a team still has to learn what a lever does to its own workload. The method is incremental. For example, lower effort and nothing else, run the project's eval, and decide to retain the setting or undo it before trying the next lever. This one-change-at-a-time procedure, available once the project has an eval, is called a hillclimb, and it converts a published estimate into a project-specific figure.